**`cloudcli.googleapis.com` and `geminicloudassist.googleapis.com`**

`cloudcli.googleapis.com` and `geminicloudassist.googleapis.com` are examples of services that run commands as the caller. On Claude Code's self-hosted Agent Proxy, the caller behind an `aws_credentials` or `gcp_access_token` entry is the proxy's own cloud identity. Keep these two hosts, and any other service of the same kind, out of that entry's `allowed_hosts` list. The requirement stands even when the `SELF_HOSTED_AGENT_PROXY_BLOCK_DANGEROUS_CLOUD_CALLS` environment variable is set, since its blocks on dangerous calls are best effort.